**Recognizing a successful External Storage deletion**

HTTP 200 together with a `type` of `"external_storage_deleted"` tells a Claude API caller that an External Storage was deleted. The body also names the storage twice, in `external_storage_id` and in the deprecated `id` field:

```json
{"id": "estrg_01SDCCSbTxrXDpWc1phhtcfK", "external_storage_id": "estrg_01SDCCSbTxrXDpWc1phhtcfK", "type": "external_storage_deleted"}
```

This response of the beta endpoint `DELETE /v1/organizations/external_storage/{external_storage_id}` (Delete External Storage) is a `BetaDeletedExternalStorage` object.